**I'm fairly new to administering this. We moved our plugin marketplace, and on a few laptops its plugins stopped working. Are they gone for good?**

Probably not. During a marketplace move in Claude Desktop on 3P, where the new entry sets `expectedName` to the marketplace's name, a device may be unable to fetch the new source, or it may reject it. On that device, the marketplace's plugins stop loading. Open the **Plugins** page there, and a banner gives the reason.

As soon as the device fetches the new source, the plugins load again. One exception applies: users may need to reinstall a plugin that was installed by a Claude Desktop version earlier than 1.44121.0.